Runners ask a marathon calendar agent for race dates, and too often the answer comes from an outdated aggregator. The developer built it on Managed Agents through the Claude API and wants it to use only official race organizers' sites.

Web domain restrictions handle this. The feature is in Beta for Managed Agents, for all models, and setup has two parts. First, send the `managed-agents-2026-04-01` beta header. Second, put `allowed_domains` (or `blocked_domains`, to exclude hosts) on the `web_search` and `web_fetch` entries of the agent toolset. The field on each entry looks like this:

```json
"allowed_domains": ["citymarathon.example", "coastalhalf.example"]
```

Three limits shape the lists. Each may hold up to 64 domains, every domain must be ASCII, and domains for `web_fetch` must not include a path. An organizer's `citymarathon.example/register` page is therefore listed for `web_fetch` as `citymarathon.example`.